After one rejected request, the developer of an astronomy club's telescope knowledge base tried two escapes. She wanted schema-shaped JSON with supporting passages attached. First she swapped the schema parameter for its older name, and then she repackaged her equipment notes as a different block type. Both attempts failed the same way.

She was combining citations with structured outputs, which the Claude API rejects with a 400 error. The parameter name makes no difference: `output_config.format` and the deprecated `output_format` both trigger it. The block type makes no difference either, since the rule applies when citations are enabled on any user-provided document, whether a `document` block or a `search_result` block. Citations need citation blocks interleaved with the text output, and the strict JSON schema of structured outputs does not allow that. Her request to `claude-opus-5-6` has to drop either the format parameter or the citations.